`clearance` is the trademark skill in IP Legal, a plugin for intellectual property work in the Claude marketplace. It performs a first pass at trademark clearance made up of two parts, a knockout check and a similar-marks check. The listing suggests using it when a new mark is proposed or when someone asks whether a mark is available. Its output is a flag list, and the listing states that this is not a clearance opinion.